An Agent Skill, a folder of instructions and resources that gives Claude a reusable capability, is portable across the three platforms that Anthropic names for it: Claude.ai, Claude Code and the API. The same skill runs on all three. According to Anthropic, it does not need to be modified for each platform, so one version of the skill serves in every one of those places.